The Code w/ Claude 2026 session "Measure twice, cut once: Closing the gap between AI intent and execution" describes two guardrails for code quality, each placed at a different point in the work. The first applies upfront and consists of improving the input fed to Claude Code. The second applies downstream and consists of core code reviews.